**Q: I think I've removed every place where we modify old turns. How do I confirm it before going live on Claude Opus 5.6?**

Run the prefix check test on Claude Opus 5.6, which finds the edits you missed. The prefix check is the Claude API's verification that the system prompt, tools, and messages before a returned thinking block are unchanged, and on Claude Opus 5.6 a failure returns a 400 error by default.

Teams coming from Claude Opus 5.5 can start the test on that model, but the run is incomplete. It doesn't cover progress updates (the `thinking` blocks that hold text between tool calls) or MCP tool lists. To cover those two, run the test on Claude Opus 5.6 itself.